When a request in Outlook halts partway even though you used the pin, consider what you did just before. Did you change folders, or open a reply, forward, or new email? Did you select the pin icon only after Claude had begun? In an organization that blocks sensitivity labels, did you select a message whose label is blocked or cannot be checked? Each of these can interrupt Claude for Outlook, and pinning the pane does not prevent them.